**Q: For a lead generation campaign, I assume the campaign-plan skill looks at lead quality and revenue, not only how many names we collect. Correct?**

Correct. Volume is only one of five lead generation metrics in the campaign-plan skill of Anthropic's marketing plugin. Total leads measures the volume of new contacts. Marketing qualified leads (MQLs) are the leads meeting a quality threshold. Cost per lead (CPL) shows the efficiency of spend. The lead-to-MQL conversion rate indicates the quality of the leads generated. Pipeline influenced measures the revenue opportunity created. Two of the five, MQLs and the lead-to-MQL conversion rate, concern quality, and pipeline influenced is the one tied to revenue.